**Q: I'm new to running several agents at once. When the multi-agent-swarm plugin launches them, do I get any say in how they work together?**

You do, in the launch command's interactive mode, which is used when you have not supplied a task list file. As reproduced in the command-development skill of Anthropic's plugin-dev plugin for Claude Code, the third setup question is "How should agents coordinate?", asked through the AskUserQuestion tool under the header "Coordination". It offers three modes:

- **Team Leader** has one agent coordinate the others.
- **Collaborative** has the agents coordinate as peers.
- **Autonomous** means independent work with minimal coordination.

This question follows the ones about agent count and task setup.